Hana's team runs Claude through Google Cloud from a Ruby service. When she tried to work with per-user records through the SDK's Google Cloud client, the `user_profiles` call failed with `NotImplementedError`, and she assumed she had misconfigured something.

The cause was her gem version. In the Anthropic Ruby SDK's Google Cloud client, `user_profiles` calls used to raise `NotImplementedError`. Version 2.3.0, released on 2026-10-23, added user profiles to that client and began sending them to the organization endpoint.

That endpoint had arrived a few days earlier. Version 1.81.0, released on 2026-10-20, switched the Google Cloud client to the v1 endpoints and added the organization endpoint. Having 1.81.0 alone is therefore not enough for user profiles on Google Cloud, and Hana needs 2.3.0 or later. If she is coming from a 1.x version, she also crosses 2.0.0, whose support for API version 2026-10-21 was a breaking change.